Picking the Claude model with the lowest token rate answers the wrong question, because a project buys finished work and tokens are only the means of getting it. If one model wraps up a job in a few turns while another needs many, the first can produce the smaller bill despite its higher listed price. Comparing options on the Claude API therefore calls for a unit that reflects the whole job, and that unit is cost per completed task.